A developer at an event-catering company lost track of the client secret that her ordering agent uses to reach a supplier's system. The agent runs on Claude Managed Agents (beta), so she plans to read the secret back through the API. She also assumes that her company's encryption key protects it.

Both assumptions are wrong. The secret is a vault credential value, the category that includes OAuth tokens and client secrets. These values are write-only, and API responses never return them, so she can't recover the secret from Claude Platform.

On encryption, customer-managed encryption keys (CMEK) don't cover vault credential values. They are encrypted with Anthropic's key even when CMEK is set up. Vault credentials stay available to her under CMEK. Other Managed Agents data, such as agent configurations and sessions, is encrypted with the customer's key.